**Got `invalid_client` connecting Claude Code to Asana. That means my redirect URL is wrong?**

No, `invalid_client` points to a wrong client ID or secret. In the setup for Asana's V2 MCP server, a redirect problem has a different error, `invalid_redirect_uri`, which indicates a redirect or port mismatch.

For `invalid_client`, compare the Client ID and Client Secret you gave to `claude mcp add` with the ones in your Asana OAuth app. For `invalid_redirect_uri`, check that the registered Redirect URL is exactly `http://localhost:8080/callback` and that it matches `--callback-port 8080`. The Asana plugin's `/asana-setup` command tells Claude to offer troubleshooting help for both errors after it has printed the setup steps.